Impel's dealer roleplay agent was built from Claude's analysis of more than 150 thousand recorded Gong calls and the company's entire Salesforce instance. It lets the automotive AI company's customer-facing reps practice hard dealer conversations in advance and pick up the in-the-room judgment that veteran reps developed through years of experience. Chief of Staff Benjy Kest, quoted in Anthropic's case study, described it as "an amount of data that no team of even 20 humans could reasonably get through in two months."